**Troubleshooting Claude artifacts**

An artifact is work that Claude builds in a panel beside the conversation and that has its own page and link. Dashboards (Claude Data), Claude Whiteboards (in beta) and connecting an artifact to tools are available on paid plans: Pro, Max, Ultra, Team and Enterprise.

**Claude built the wrong kind.** Tell it which one you meant, for instance "make this a Claude Slides deck" or "give me this as a file for PowerPoint." If you wanted a board, ask for it by name, as in "Start a whiteboard to plan our product launch."

**The figures in my Claude Doc are out of date.** A doc shows numbers as they were at the moment Claude pulled them. Ask again to get the latest. If the figures should stay current, ask for a dashboard or custom artifact that reads from your connected tools.

**A dashboard caption has a typo.** Turn on editing, retype the title or caption, and save.

**A dashboard chart or number needs to change.** These changes go through Claude. Ask in the conversation, or leave a comment with Send to Claude checked. The same two routes apply to a custom artifact, which is what Claude builds for work like a quiz or a planner.

**The text in my animation is wrong.** Open Tweaks and retype the on-screen text. It saves as you go.

**A coworker can't open my artifact.** Other people have no access until you share it. Click Share at the top right of the artifact and choose what each person can do. Check also that the coworker has a Claude account, because people you invite need one.